**The `updates` display mode: request side and rendering side**

The `updates` display mode, a beta, lets an application show every progress update that Claude Opus 5.6 writes during agentic coding. It has two parts. On the request side, send the `thinking-display-updates-2026-08-18` beta together with this setting:

```text
thinking: {"type": "adaptive", "display": "updates"}
```

On the rendering side, show users the `text` blocks and also each `thinking` block that has text in it. The setting puts summaries into the progress-update `thinking` blocks, and the rendering step gets them onto the screen.